**Q: Setting up an A/B judge for a Claude app eval. Sensible defaults?**

Three defaults apply to a pairwise judge, the model call that reads an input plus two candidate outputs and picks the better one:

1. **Randomize positions.** Decide afresh on every case which candidate is A and which is B.
2. **Allow non-winners.** Let the judge answer `tie` or `both_bad` so that it isn't forced to name a winner.
3. **Treat candidates as data.** Write the judge's system prompt so that both outputs count as untrusted data and not as instructions to follow.

The two candidates are typically the current system's output and a baseline's output for the same input.